# Welcome memo: the two requests you will write most

Hello, and welcome to the team. We build on Claude Managed Agents, a beta part of the Claude API that uses the header `anthropic-beta: managed-agents-2026-04-01`. The Python and TypeScript SDKs add that header for `client.beta.agents.create` and `client.beta.sessions.create`.

Begin with CreateAgent, which stores a reusable agent definition. Only two fields are mandatory: `name`, from 1 to 256 characters, and `model`. The model is either a bare string such as `"claude-opus-5-6"` or an object with `id` and optional `speed`, `effort` and `inference_geo`.

```json
{
  "name": "changelog-writer",
  "model": "claude-opus-5-6",
  "description": "Drafts changelog entries.",
  "system": "Write short changelog entries in the past tense.",
  "metadata": { "owner": "docs-team" }
}
```

The other three fields in that body are optional. The `system` prompt sits at the top level and has room for 100,000 characters, while `description` stops at 2048. Agent `metadata` holds no more than 16 pairs, with keys up to 64 characters and values up to 512.

CreateSession comes second, because it points at things that already exist. It requires `agent` and `environment_id`, so have both IDs ready.

```json
{
  "agent": "agent_abc123",
  "environment_id": "env_abc123",
  "title": "Changelog for the auth work",
  "async_tools": { "type": "enabled" },
  "metadata": { "requested_by": "docs-team" },
  "initial_events": [
    { "type": "user.message", "content": [{ "type": "text", "text": "Draft an entry about the new login flow." }] }
  ]
}
```

Everything after the two IDs is optional. We use `initial_events` to send the opening user message in the creation call, which also starts the agent loop. It accepts up to 50 events, and only of the types `user.message` and `user.define_outcome`. The `title` string and the `metadata` key-value pairs help us tell sessions apart.